An operations director at a mid-sized logistics firm has three separate errands on her list. She wants to link Claude to the tools her team already uses, she wants to look at finished products that run on Claude, and she wants to find an outside firm that could help with the work. She assumes this means three separate searches.

Anthropic announced that Claude Marketplace was available, and it covers all three errands. The Claude Marketplace brings three categories into one place: connectors and plugins, Claude-powered agents and products, and service partners. Her first errand maps to connectors and plugins, her second to Claude-powered agents and products, and her third to service partners. Because Anthropic gathered the categories together, she can browse all three in Claude Marketplace.